**Q: Isn't Newfront one of those insurance-tech companies trying to replace brokers with AI?**

No, Newfront takes the opposite position. According to Anthropic's Newfront case study, many insurance-tech companies try to fix the industry's inefficiencies by fully automating insurance, in the belief that removing human brokers will cut costs and speed things up. Gordon Wintrob, co-founder and CTO of Newfront, said the company sees it differently and that "the insurance industry needs both human expertise and advanced technology." He described the division of labor this way: "Our platform uses AI to handle routine tasks so our brokers can focus on what matters: providing strategic guidance and solving complex problems for clients."